**Q: Is it true that Chronograph replaced paid lead-gen tools with workflows it built on Claude?**

Yes. Anthropic's case study says Chronograph, the private equity portfolio monitoring platform, replaces expensive vendor tools with custom AI-powered lead generation workflows. Its sales teams built these workflows with Claude to monitor media sources and industry announcements for leads, saving dozens of hours weekly.

Michael Santos, Chronograph's Global Head of Sales, credited the Model Context Protocol (MCP) connections in particular: "Integrating Claude and especially its MCP integrations into our workflows helps our sales reps save significant time on administrative tasks before and after meetings—giving us more time for building relationships and driving outcomes for our revenue pipeline."